**We're doing a year-over-year comparison of Claude API usage that reaches back into autumn 2025. One endpoint for the whole thing?**

You'll need two sets of endpoints, split by date. The beta Usage and Cost Analytics API (`GET /v1/organizations/analytics/usage` and `GET /v1/organizations/analytics/cost`) accepts a `starting_at` only on or after 2026-01-01 and within the last 456 days, so autumn 2025 is out of its reach.

For the older side, use the legacy Admin API reports, `GET /v1/organizations/usage_report/messages` and `GET /v1/organizations/cost_report`. They have no date floor and are still supported, but they aren't in the SDKs, so call them with raw HTTP. Check your platform first: Console organizations have both legacy reports, Claude Models on Google Cloud (Anthropic managed) has only the usage report, and Claude Platform on AWS has neither.